**A developer edited several files during a Claude Code session, but the Compliance API transcript mentions only some of them. Is data missing?**

Not necessarily. For local sessions (those on a Claude Enterprise user's machine), Anthropic records the conversation server-side as its requests reach the Claude API. Nothing is installed on the device, and nothing is collected beyond the requests the client already sends.

The transcript therefore shows what Claude was asked to do and what it returned, not what occurred on the device. File and network activity is visible only through the tool calls and tool results in the transcript. Activity that never reaches the API is not captured, such as a local file the session never sent.